Whatever directory you are in when you start a self-hosted Claude Managed Agents (beta) worker becomes its working directory, unless you choose another with the CLI flag `--workdir` or the SDK option `workdir` (Go: `Workdir`). If the result is, say, a folder in your home directory, the agent's system prompt needs an update telling Claude where the skill files are. The location that needs no such update is the one Anthropic's cloud sandboxes use for skills and repositories, also seen in the self-hosted samples: `/workspace`.